Halfway through porting a warehouse robotics help tool to Go, an engineer assigns a retrieved paragraph, held in a string variable, directly as the body of the passage being sent to the Claude API. The link and the heading were accepted as plain strings, but the compiler rejects this line.

The passage is a `search_result` block, the Claude API's container for text a developer retrieved. In the Anthropic Go SDK its type is `anthropic.SearchResultBlockParam`, and the `Content` field is a slice of text blocks rather than a string. A single paragraph is written as a one-element slice, for example `[]anthropic.TextBlockParam{{Text: "Send the API key in the Authorization header."}}`. `Source` and `Title` stay strings.

```go
passage := "Send the API key in the Authorization header."

block := anthropic.ContentBlockParamUnion{OfSearchResult: &anthropic.SearchResultBlockParam{
    Source:    "https://docs.example.com/auth",
    Title:     "Authentication",
    Content:   []anthropic.TextBlockParam{{Text: passage}},
    Citations: anthropic.CitationsConfigParam{Enabled: anthropic.Bool(true)},
}}
```